A project manager overseeing a move to strict TypeScript keeps hearing that the nullability review is "nearly finished" and wants a way to know when it truly is. The gap inventory prompt in Anthropic's Claude Code Migration Kit gives a countable answer. The gap inventory is a table with one row for each site where the target language demands something, such as nullability, that the source language left implicit. The prompt tells Claude to start with a sweep: enumerate every site where the gap appears "by grep and script, not judgment", then write the list to a file with a count. That list is the definition of done. The inventory is complete when every site on it has a row, and not before, so the manager can compare the rows against the sweep's list.